An IT analyst who supports a legal department notices that the team's feed of European cybersecurity guidance has gone silent. Before debugging her own setup, she wants to know whether the problem is on the publisher's side.

If the feed came from ENISA, it is. The reg-feed-watcher source catalog in Anthropic's claude-for-legal regulatory-legal plugin, with URLs verified as of May 2026, warns that ENISA discontinued its RSS feeds with its new website. The entry, which covers cybersecurity and NIS2 guidance, lists no feed URL and gives the format as email.

Until ENISA launches a new subscription mechanism, only email alerts are available. The catalog points to `enisa.europa.eu/rss-feeds-discontinued-new-subscription-mechanism-coming-soon`. She should also note the catalog's rule for email-only sources: using them with the watcher requires a Gmail or Outlook MCP.